**`### Documents read at setup` in the Claude for Manufacturing profile**

`### Documents read at setup` is a heading in the plant profile, the record of a plant's setup written by the onboarding skill of the Claude for Manufacturing plugin. It can grow after the first setup. According to the config profile contract, `config-profile.md`, further documents that a user supplies ("here's more") add rows under this heading. Beyond those rows, the documents touch only what they were confirmed to change, in keeping with the rule that a reconfigure never wipes unrelated configuration.